**Q: I'm new to this. My lease summaries come out in a different shape every time. What should the prompt actually ask Claude for?**

The Claude Cookbook's summarization guide offers a model to follow in the prompt it sends to `claude-sonnet-5-5` when building index summaries of sublease agreements. It names six aspects to cover: parties involved, property details, term and rent, responsibilities, consent and notices, and special provisions. Each comes with specifics, such as start date, end date, monthly rent and security deposit under term and rent.

For format, it requests bullet points nested within an XML header per aspect and gives an example:

```
<parties involved>
- Sublessor: [Name]
// Add more details as needed
</parties involved>
```

Finally, it tells Claude to write "Not specified" wherever information is not explicitly stated in the document.